domain-analyst is one of a group of four components in the Timebase Atlas plugin on the Claude marketplace, alongside architect, builder and reviewer. It takes material about a domain and turns it into a structured Timebase Atlas domain summary. The listing names the kinds of input it works from: a description, interview notes, documents, tag lists, equipment registers and exports.